**`ANTHROPIC_API_KEY` in the Anthropic SDK for Python**

`ANTHROPIC_API_KEY` is the environment variable from which the `Anthropic` client in the Anthropic SDK for Python takes its Claude API key by default. Because of that default, the `api_key` argument can be omitted. These two clients use the same key:

```python
import os
from anthropic import Anthropic

client = Anthropic(api_key=os.environ.get("ANTHROPIC_API_KEY"))
client = Anthropic()
```

The first form only spells out what the second one does on its own.